A DevOps engineer at a ticketing company likes tidy infrastructure. While connecting the AWS account to the company's Anthropic organization, she wants to rename the role in the setup to match house naming rules, then finish the process from her home laptop.

Both plans run into how the Verification Portal works. The setup that grants verification access has to be run in the account she entered, exactly as the portal displays it, because verification looks for precisely that setup. On AWS, that means the role keeps its name, `AnthropicVerification`.

When the setup is done, she clicks "I've granted access". The portal saves the attempt from that point on, but only in the browser she used. Her home laptop wouldn't have it, so she runs the setup unchanged and returns to the same work browser to continue.